**`EventOccurrence` in the MCP Events extension**

`EventOccurrence` is the shape of a delivered event in the Model Context Protocol (MCP) Events extension (SEP-3415, Final, created 2026-10-05). It appears in three places, one per delivery mode: as each entry of `events[]` in a poll result, as the params of `notifications/events/event` in push delivery, and as the body of a webhook event delivery. Push notifications add the stream's subscription ID in `_meta`. Not every webhook body is an `EventOccurrence`, because webhook delivery also sends control bodies that are not events.